**Q: If a latency search replaces my one-change-per-round eval loop for speeding up a Claude app, can I throw the loop away?**

Keep it, because it still has two jobs in latency work. The first is its saved state: the hill-climb loop stores its progress on disk, which survives interruptions and preserves the history of what you tried. The second is prompt text. After the latency search, which measures model, effort and thinking together, has fixed the model and the `effort` level, edits to the prompt wording can be climbed in the ordinary loop: apply one change, rerun the eval, compare the result. The order matters here. Let the search settle model and effort, and climb the prompt afterward.